A partnerships lead copies a scrap from her notes: "Jane Smith, VP Engineering, Notion." She isn't sure whether to tidy it up before looking the person up. With the Apollo plugin's enrich-lead skill she can pass it as is:

```
/apollo:enrich-lead Jane Smith, VP Engineering, Notion
```

The first step of the skill tells Claude to extract every identifier available in the input. The list covers first name and last name, company name or domain, LinkedIn URL, email address, and job title. The job title is used as a matching hint.

From her note, Claude would take Jane as the first name, Smith as the last name, Notion as the company and VP Engineering as the hint. Had she included an email or LinkedIn URL, Claude would extract those too, and the later lookup uses all available identifiers.